**The full aesthetics prompt**

The full aesthetics prompt in the Claude Cookbook guide "Prompting for frontend aesthetics" (October 21, 2025) is a block of system-prompt text that covers typography, color and theme, motion, and backgrounds together. It works well as a general-purpose baseline for getting distinctive frontend designs from Claude, and the guide's notebook runs it with `claude-sonnet-5-5`. When you want more targeted control, the guide points instead to isolated prompts, which address a single design dimension or fix one theme.